**When exactly does my code get control?**

*Iterating over the Claude SDK tool runner, do I see Claude's message before or after my functions have been called?*

Before. Each iteration of the tool runner (beta) yields the assistant message first, while the tools it requests have not yet executed. That moment is where your code can step in.

Three needs are met this way without a manual loop. Error interception lets you inspect a tool result before it returns to Claude. Result modification lets you change that result. Per-turn retries and parameter changes let you, for instance, re-run a truncated turn with a higher `max_tokens`. Human approval is the exception: the manual loop is recommended for it, since seeing a call first doesn't let you block it in every SDK.